Testers of a satellite-imagery labeling tool report that the cancel button works on some workers and does nothing on others. The tool's session uses dynamic workflows, and the unresponsive workers all have a `workflow_run_id` set.

Claude Managed Agents (beta, header `managed-agents-2026-04-01`) treats those threads differently. A workflow run creates its own session threads, recognizable by a non-null `workflow_run_id`. In a session with dynamic workflows, a `user.interrupt` event ends no run, and an interrupt whose `session_thread_id` names a run's thread stops nothing.

Pending tool calls follow a similar split. An interrupt closes the pending tool calls of other child threads, but it should not be relied on to close those of a run's thread. The developer can check `workflow_run_id` (`None` in Python for ordinary threads) and offer the per-worker cancel button only where it is empty.